**Q: Am I right that I don't need to put my organization's API key on the host to run the MongoDB cookbook's Docker sandbox?**

Correct. The self-hosted sandbox of the MongoDB Atlas cookbook for Claude Managed Agents uses no org API key anywhere. Its only Anthropic credential is the environment key. On the host, the `ant beta:worker poll` poller uses that key to claim work. The same key is passed into each per-session container as `ANTHROPIC_ENVIRONMENT_KEY`, where it serves the per-session calls: the event stream, the lease heartbeat and the force-stop.